Changes to trusted device settings are reported per product in the Claude Compliance API, so matching the Claude Code identifier alone misses changes to the Cowork setting. Each record gives the old and new state as `previous_value` and `current_value`, which are true, false or null. The records are entries in `updates` on `ClaudeOrganizationSettingsUpdated` activities listed by `GET /v1/compliance/activities`. Cowork trusted devices enforcement uses the `type` `"cowork_trusted_devices_required"`, and the Claude Code trusted devices setting uses `"claude_code_trusted_devices_required"`.